**Q: Our network blocks api.anthropic.com, and in our 3P Claude Desktop deployment web page fetches in Code sessions fail, even for sites we allow. Why would that host matter, and is there a fix?**

It matters because a Code session contacts api.anthropic.com before it fetches a web page, so a network that blocks that host makes the fetch fail. The fix is `skipWebFetchPreflight`, which Claude Desktop v1.37937.0 (2026-08-25) added for third-party (3P) deployments. With the setting enabled, Code sessions skip that contact with api.anthropic.com before fetching a page.

The setting is off by default, which means updating to v1.37937.0 or later isn't enough by itself. You have to enable `skipWebFetchPreflight` as well.